A product manager at a real estate agency is planning an app in which agents handle unwanted callers on their own phone lines, without touching company-wide rules. Zoom Phone treats these as an extension's inbound block rules. The partner-built Zoom plugin in anthropics/knowledge-work-plugins lists their granular OAuth scopes, meaning the permission string for each API endpoint.

Three endpoints apply. Adding an extension's rule uses the first scope below, deleting one uses the second, and listing an extension's rules uses the third:

```
phone:write:extension_inbound_block_rule
phone:delete:extension_inbound_block_rule
phone:read:list_extension_inbound_block_rules
```

Each of the three is listed with no suffix, as shown, and also in `:admin` and `:master` variants, for example `phone:write:extension_inbound_block_rule:admin` and `phone:write:extension_inbound_block_rule:master`. Account-level rules differ on this point: scopes such as `phone:write:inbound_block_rule` are listed only with `:admin` or `:master`. The `extension_` part of the name tells the two families apart.